`content.input` is where the structured JSON sits in a Claude tool-use response in the Anthropic Python SDK. The Claude Cookbook's JSON extraction recipe (April 3, 2024) reaches it by looping over `response.content`, matching a block whose `type` is `"tool_use"` and whose `name` is the tool that was defined, then breaking. The result variable starts at `None`, so a fallback message prints when no matching tool call appears.

```python
json_sentiment = None
for content in response.content:
    if content.type == "tool_use" and content.name == "print_sentiment_scores":
        json_sentiment = content.input
        break

if json_sentiment:
    print(json.dumps(json_sentiment, indent=2))
else:
    print("No sentiment analysis found in the response.")
```